**I assumed `GET /v1/compliance/groups` would embed each group's members. Where are they?**

Members come from a separate call. The Compliance API offers three group endpoints. List Compliance Groups is the one you used, a paginated list of role-based access control (RBAC) groups and groups provisioned through SCIM. Get Compliance Group fetches one group by ID. List Compliance Group Members, at `GET /v1/compliance/groups/{group_id}/members`, is called once for each group:

```bash
curl --fail-with-body -sS -G \
  "https://api.anthropic.com/v1/compliance/groups/rbac_group_01P9qRsTuVwXyZa2BcDeFgHjK/members" \
  -H "x-api-key: $ANTHROPIC_COMPLIANCE_ACCESS_KEY" \
  -H "anthropic-version: 2026-10-21"
```

Both lists take the same `limit` and `page` parameters as the organization users endpoint, and so does the roles list. The members call needs `read:compliance_user_data`, while listing or getting groups needs `read:compliance_org_data`.